Suppose a display is too large for the model's image limit and the application sends Claude screenshots at half size. A click that Claude requests at (400, 300) then belongs at (800, 600) on the real screen, because Claude reports positions in the pixel space of the full-display screenshots it received. Remembering the scale factor is what makes that conversion possible. Resizing on the way in and scaling coordinates on the way out is the whole job with `computer_toolset_20260801`, the Claude API computer use toolset, which has no display dimensions to configure.